# Case study: adding previews without disturbing a session archive

A team archives Claude Managed Agents session events for later analysis. When the front-end group opted the shared stream connection in to event deltas (beta, `managed-agents-2026-04-01` header), which preview agent output as it is generated, the archive's owner reviewed four points.

**Routing by type name.** The archiver split each event type on the dot to pick a table. That works for persisted events, which are named `{domain}.{action}`, such as `agent.message` and `session.status_running`. The preview types `event_start` and `event_delta` break the convention, so the router now tests for those two names first and hands them to the display layer.

**Which text to keep.** Someone proposed archiving the joined deltas to avoid waiting. The owner declined. Deltas may be shed under load, and their concatenation for an `(event_id, index)` key is promised only to be a prefix of the buffered event's `content[index].text`. The buffered `agent.message` is the record.

**When display memory can be freed.** After the buffered `agent.message` with a given `id`, the connection sends nothing more for that `id`, and it never sends a second `event_start` for one `event_id`. The display layer therefore drops its preview at that moment and shows the message's content.

**Whether thinking text can be captured.** An analyst hoped that previewing `agent.thinking` would fill a column with reasoning. It would not. For that type the stream emits an `event_start` to signal that a thinking block began, with no `event_delta` events afterward, and the buffered `agent.thinking` event is a progress signal holding no thinking content. Text fragments arrive only for `agent.message`.